Anthropic can spot that several of your end customers' Claude Platform user profiles share a name or an email address only if you hashed those values consistently. Switching hash functions partway through, or handling capital letters and spaces differently from one profile to the next, yields values that don't match. The function is your choice and the computation is yours to run. Results go in `external_user_details` as `name_hash` and `email_hash`; the latter is needed because no field holds a plain email address.